The weekly quality report for a real-estate listing writer claims that declined requests tripled after the team switched its agent to async tools. Support tickets stayed flat. The agent runs on Claude Managed Agents, and the report adds one to a counter for each `session.status_idle` event in which `stop_reason.type` or `stop_details.type` is `refusal`.

The detection test is right, but the counting isn't safe. In a Claude Managed Agents session with async tools, idle events that arrive later can repeat a refusal that an earlier one already reported. Several matching events may therefore describe a single refusal.

The team should record that a refusal has been handled and avoid counting a repeat as new. The same care applies to anything else triggered by the event, such as an email to the listing's owner. The script and thread rules for async tools cover how these repeats behave.